Larger organizations were more likely to run AI agents on multi-step work. Among startups and SMBs, 53% used multi-step agents, 13% ran them across functions or end to end, and 8% let them operate autonomously with limited human oversight. Mid-market companies reported 55%, 15% and 12% on those three measures. Enterprises topped each one, with 62%, 20% and 15%. The comparison appears in the 2026 State of AI Agents Report from Anthropic.